During code review at a dog-grooming booking service, a reviewer sees "2500" in the line that limits an agent run's spending and flags it: surely nobody approved two and a half thousand dollars for one job.

The number is fine. A Claude Managed Agents session budget (beta) counts cents, not dollars. In the Anthropic Rust SDK, `.amount("2500")` caps the session at $25.00, and "500" caps it at $5. Changing the string to "25" would mean 25 cents. A comment beside the value prevents the same alarm next time:

```rust
// In cents, so $25.00.
let cap = BetaMonetaryAmount::builder().amount("2500").currency(BetaCurrency::Usd).build();
```

The cap is attached through `.budget(BetaManagedAgentsBudget::limit(cap))` on `SessionCreateParams`. It belongs in the parameters that create the session, as a budget can't be added afterwards.